To make a daily job lighter, a developer at a furniture-assembly booking service wants it to stop re-reading last week's Access Transparency events and fetch only new ones.

In `axt-verify`, Anthropic's verifier for the transparency log (beta), the `--overlap` flag changes that duration, but the default has a purpose. `run` starts 7 days (by `created_at`) before the newest event that the previous run read. Seven days is longer than the Activity Feed's 2-business-day delivery time, so events listed late or out of order still fall inside a later run's window.

The window is also a limit: `run` re-checks only recently served events, not the whole history. To detect an older event that was removed from or rewritten on the feed, keep the events you export, re-export that range from the Activity Feed later, and compare it with the kept copies.